**Adaptive thinking is on, but one response in my tool loop came back with just a tool call. No thinking block. Bug?**

No. With adaptive thinking on the Claude API (`thinking={"type": "adaptive"}`), a response can have no thinking block, because Claude can skip it when the next step is obvious. In an illustrative agent on `claude-opus-5-6`, the first response to a follow-up question goes straight to a `tool_use` block.

You need no special case as long as the loop checks each block's type and appends the whole response. In Python:

```python
for block in response.content:
    match block.type:
        case "thinking" if block.thinking:
            print(f"[thinking] {block.thinking}")
        case "tool_use":
            print(f"[tool_use] {block.input['id']}")
        case "text":
            print(f"[text] {block.text}")
messages.append({"role": "assistant", "content": response.content})
```

When thinking is absent, that branch never matches and the rest runs normally.